**Q: Are there formatting mistakes the tabular-review skill in claude-for-legal is told to avoid when it writes the Excel file?**

The Excel Output Spec for this skill in Anthropic's corporate-legal plugin gives Claude several prohibitions, including these three:

- Quotes are not to be truncated to fit a cell. Claude should wrap the text or put the full quote in the cell comment.
- Cells in the data region are not to be merged, because lawyers will sort and filter.
- The table is not to be written without the `_schema` sheet (column definitions) and the `_summary` sheet (counts and reminder text). The spec says this self-documentation "is what makes the file trustworthy."